**Is `session.status_idled` a typo for `session.status_idle`? I keep seeing both in Claude Managed Agents material.**

Both spellings are correct, and they belong to separate namespaces. One set names events on the SSE (server-sent events) stream, and the other names webhook `data.type` values, which Anthropic POSTs to your endpoint.

| SSE event type | Webhook `data.type` |
|---|---|
| `session.status_idle` | `session.status_idled` |
| `span.outcome_evaluation_end` | `session.outcome_evaluation_ended` |

The second row shows that even the prefix can differ, so you can't derive one name from the other by adding a suffix. In a webhook handler, compare `data.type` against the webhook names only, and don't reuse constants defined for your SSE code.